**Starting `CronScheduler` with `initialize()`**

`CronScheduler.initialize()` starts the time-based listeners of the Claude Agent SDK email-agent demo (TypeScript). Its first argument is the `ListenersManager` instance that holds the loaded listeners, and its second is an array that maps listener IDs to cron expressions. In this example `0 9 * * *` runs at 9am daily and `0 9 * * 1` runs at 9am on Mondays:

```typescript
const scheduler = new CronScheduler();
await scheduler.initialize(listenersManager, [
  { listenerId: "daily_summary", cron: "0 9 * * *" },  // 9am daily
  { listenerId: "weekly_report", cron: "0 9 * * 1" }   // 9am Mondays
]);
```